**Printing the agent's reply from a Managed Agents stream, Rust?**

*Stream is open and events arrive. Which one has the text?*

Look for the `AgentMessage` variant of `BetaManagedAgentsStreamSessionEvents`. In the Rust SDK for Claude Managed Agents (beta), its `content` field is a collection of content blocks of type `BetaManagedAgentsAgentMessageContentBlock`. Loop over them, pick out the `Text` variant and read `block.text`:

```rust
use anthropic::types::beta::sessions::events::{
    BetaManagedAgentsAgentMessageContentBlock as Block,
    BetaManagedAgentsStreamSessionEvents as Event,
};

while let Some(event) = stream.try_next().await? {
    match event {
        Event::AgentMessage(message) => {
            for block in message.content {
                if let Block::Text(block) = block {
                    println!("{}", block.text);
                }
            }
        }
        _ => {} // tool calls and status events need their own arms
    }
}
```

Here `stream` comes from `client.beta().sessions().events().stream(&session.id).await?`. The `if let` passes over any block that isn't text.